Whether a TRES Finance cost basis calculation is running, finished or has never happened is reported by one of three values. `IN_PROGRESS` means it is still running, `DONE` means it has finished, and `ITEM_NOT_FOUND` means it was never calculated. The value arrives in the `status` field, alongside `firstStartedAt`, `lastFinishedAt` and `updatedAt`, from this query in the tres-cost-basis skill of the TRES Finance plugin for Claude Code:

```graphql
query CostBasisGetStatus {
  costBasisGetStatus {
    status
    firstStartedAt
    lastFinishedAt
    updatedAt
  }
}
```